After an experiment with several test sessions and an uploaded sample dataset, a developer wants everything gone. That takes two kinds of API action: one deletes the sessions, and another deletes the uploaded dataset file. Claude Managed Agents, Anthropic's beta agent harness, treats session deletion and uploaded-file deletion as separate steps, and both are available whenever the developer chooses.